**Matter workspaces in the Corporate Counsel plugin**

Lawyers in private practice, whether solo or at a small or large firm, handle many clients and engagements at once. The corporate-legal plugin (the Corporate Counsel plugin) in Anthropic's claude-for-legal GitHub repository addresses this with a skill named `matter-workspace`. A matter workspace holds the context of one client or engagement apart from all the others. The skill describes itself as a thin file-management layer, and the plugin's substantive skills read it whenever they need to know which matter they are working in.

One command controls the workspaces. Its argument hint is `<new | list | switch | close | none> [slug]`, where a slug is the short name that identifies a matter, and the skill dispatches on the first token of `$ARGUMENTS`:

```
/corporate-legal:matter-workspace new <slug>
/corporate-legal:matter-workspace list
/corporate-legal:matter-workspace switch <slug>
/corporate-legal:matter-workspace close <slug>
/corporate-legal:matter-workspace none
```

In order, these create a matter, show the matters with their status and an active flag, set the active matter, archive a matter, and detach from any active matter so that work happens at practice level only.

The feature starts switched off. In-house users have a single client and run from practice-level context alone, so they have no use for it. Workspaces become active in one of two ways: at cold-start (the plugin's first-run interview) for private-practice users, or through an edit to the `## Matter workspaces` section of the practice-level CLAUDE.md, the file that holds the practice profile.

The stated aim is that context from one matter does not leak into another. To that end the skill says it never reads across matters unless `Cross-matter context` is `on` in that same CLAUDE.md.